A released Zoom Meeting SDK app for Windows needs fewer SDK folders than a development setup does. Building the app calls for link libraries, header files and runtime DLLs, which come from `\lib`, `\h` and `\bin` respectively. Shipping it calls only for the runtime DLLs, so the Zoom plugin's deployment guide in Anthropic's knowledge-work-plugins repository tells developers to copy the DLLs from `\bin` into their app's directory. The SDK folder required at release is `\bin` alone.